A pipeline that still runs an older Terraform release lacks something that the beta Anthropic Terraform provider (`anthropics/anthropic`) relies on, namely support for write-only secrets. Those secrets set the requirement for the whole setup. Any machine that runs the configuration, whether a build runner or a laptop, should therefore have Terraform 1.11 or later installed.